A playbook fix in an oncall-kit channel can begin with a mistaken diagnosis. Once an engineer reports the error in the thread along with their own findings, the correction is logged by the Claude on-call agent. A pull request follows only where the error reveals a playbook gap, and a human reviews it. Anthropic's `ONBOARD.md` describes this path under the heading "If it's wrong, noisy, or annoying".